Usage in Claude Code can keep growing during stretches when you haven't typed anything. The explanation is that several features send requests on their own: subagents that Claude started to handle delegated tasks, the check that a goal runs after every turn, and any active `/loop`. To hold costs down, watch these sources, which together make up the session's background work.